`claude_project_id` is a Usage and Cost Analytics API (beta) dimension for breaking down Claude usage and cost by claude.ai project. Grouping or filtering by it, or by project tags, works for Claude Enterprise organizations that have access to project tags. Other callers receive a `400` error. Keys of a parent organization follow separate rules. Requests that include chat and session tags fall under the same rules as project tags.

```text
group_by[]=claude_project_id
```